The operations manager at a small software firm has been asked whether a private market data tool would suit only the founder, who deals with investors, or whether the sales and product staff could use it too. He needs to know who it was designed for before he recommends it to anyone.

Crunchbase gives a direct answer for Crunchbase MCP, its listing in the Claude marketplace that brings private market data and predictive signals into AI tools and agents. Crunchbase says it is built for investors, go-to-market teams and product builders, and then widens the group to "anyone else who needs answers, not just search results." By that description, the firm's sales staff fall under go-to-market teams and its product staff under product builders, so the intended audience reaches well beyond investors. Crunchbase defines that audience by the need for an answer rather than a list of results.